The length of a thinking summary from Claude Sonnet 4.6 (`claude-sonnet-4-6`) is not what a thinking budget measures. Under the Claude API's legacy manual extended thinking, the budget applies to the full thinking behind that summary, and it works as a goal, not a hard ceiling. The response needs room too, so the value has to stay below `max_tokens`; interleaved thinking is the exception to that rule. The field that holds this value is `budget_tokens`, sent with `type: "enabled"` in the `thinking` parameter.